`git -c`, used inside a `checkout` or `post-session` hook on a Claude Code self-hosted runner (v2.1.280 or later), overrides a `GIT_CONFIG_KEY_n` pair, whether the runner set it or you exported it:

```bash
git -c commit.gpgsign=false commit -q -m "runner snapshot: $CLAUDE_RUNNER_SESSION_ID"
```

It has no effect on `GIT_ALLOW_PROTOCOL`, `GIT_SSH_COMMAND` or `GIT_ASKPASS`, because git reads those ahead of any configuration. The runner leaves these three as you set them in its environment. Self-hosted environments are in public beta on Team and Enterprise plans.